The Meeting.ai plugin, a Claude marketplace listing for recording, reading, and sharing meeting notes, shows four skills under "What's included." They are meeting-ai-edit-notes, meeting-ai-overview, meeting-ai-record-meeting, and meeting-ai-setup. Each of the four comes with a description that begins "Use when the user" and names the situations in which that skill applies.